Riders on a live cycling class complain that when their home Wi-Fi drops, the screen gives no hint whether the class is coming back. Marco, who maintains the app, wants a status banner.

In the Zoom Video SDK for Web, the `connection-change` event fires when the session's connection state changes. The payload carries a `state` and an optional `reason` string. There are five states: `Connected` means successfully connected to the session, `Connecting` means attempting to connect, `Reconnecting` means the connection was lost and the SDK is attempting to reconnect, `Closed` means disconnected from the session, and `Fail` means the connection failed.

```typescript
client.on('connection-change', (payload: {
  state: 'Connected' | 'Connecting' | 'Reconnecting' | 'Closed' | 'Fail';
  reason?: string;
}) => {});
```

Marco shows "trying to get you back" on `Reconnecting`, and displays `reason` only when it is present.